**Listing targets by `capp_` ID in Python**

`bundles.targets.list`, under `client.beta.organization.claude_tag`, returns the attachments of one Claude Tag Bundle (a named set of access) to Slack channels and workspaces.

```python
client = anthropic.Anthropic()

targets = client.beta.organization.claude_tag.bundles.targets.list(
    "capp_011CZkZjLP1cWxj5EtMmdgbq"
)

for target in targets:
    print(f"{target.id}: {target.type}")
```

The list is paginated, and the `for` loop requests more pages as needed. Targets don't show all of Claude's access. The method belongs to the Claude Tag API, in beta for Claude Enterprise organizations only.